Three retries in a row have changed nothing for the developer of a moving company's quote assistant. Initialization has to register its certificate authority (CA), and the credential it was given for that job isn't valid.

This is a Claude Enterprise MCP tunnel, and a plain rerun is the wrong repair. Setup can need a setup token, for example to add its CA to the tunnel. When it needs one and has none that is valid, the repair is to run setup with a new token, which an Owner creates for this tunnel under **Setup tokens**.

A passing run leaves one more decision. If setup interrupted an install or another procedure, the developer goes back and finishes it. If setup passed and interrupted nothing, the next step is to check whether to switch to a CA that setup added.